Is an older endpoint's signing secret under Anthropic's key or under your customer-managed encryption key? The API response can't say. If you're unsure, update the endpoint and replace its secret, which moves `name`, `description`, and the secret under the default workspace's key; the previous secret stops working at once. Checking a field isn't an option, because an organization webhook endpoint (Claude API, beta) has none that identifies the protecting key.